**Q: Short titles like "SSO Setup" are best for help articles, aren't they? What does Anthropic's `/kb-article` skill say?**

The skill, part of the customer-support plugin in anthropics/knowledge-work-plugins, lists "SSO Setup" as a bad title. It favors specific knowledge base titles containing what customers look for, and gives four comparisons:

| Good title | Bad title | Reason |
|---|---|---|
| "How to configure SSO with Okta" | "SSO Setup" | It is specific and includes the tool name. |
| "Fix: Dashboard shows blank page" | "Dashboard Issue" | It includes the symptom customers experience. |
| "API rate limits and quotas" | "API Information" | It includes the terms customers search for. |
| "Error: 'Connection refused' when importing data" | "Import Problems" | It includes the exact error message. |